JSON Schema and PHP spell several types differently, and the Claude PHP SDK translates between them for structured outputs. A schema field of type `"number"` comes from a `float` property, `"integer"` from `int`, and `"boolean"` from `bool`. The names `"string"` and `"array"` correspond to the PHP types `string` and `array`. When the response should contain an object inside another object, type the property as a class implementing `StructuredOutputModel`, the SDK's interface for schema classes. The SDK works all of this out from native PHP 8 property types, a process known as type inference.